A team's tooling shifts over time: its GitHub repositories change, a credential for an outside service needs an update, or a domain must be allowed or blocked. In Claude Tag these items are parts of a Bundle, the named set of access attached to Slack channels or workspaces, as are its plugins and its instructions for Claude. All of them can be changed from code, and the Bundle can be attached or detached the same way. The interface for this is the Claude Tag API, a beta for Claude Enterprise organizations only.